**Zero data retention, Claude Science filtering and connector counts in Rust**

Zero data retention for a Workspace is expressed in the Anthropic SDK for Rust by the `safeguards_storage` value `none`. Filtering usage and cost reports by Claude Science, seeing connector file upload and download counts in user analytics, and recognizing the `schema_compilation_rate_limit_exceeded` error code arrived alongside it, while five never-sent webhook events were dropped. These changes all shipped on 2026-12-18 in version 0.3.0.